A solar installer's quoting tool has a function that returns roof measurements, and its developer is unsure how to get the numbers back to the agent that asked. In Claude Managed Agents (beta), such a function is a custom tool. The request arrives as an `agent.custom_tool_use` event; your code runs the tool, produces text and sends a `user.custom_tool_result`. In TypeScript, for a call whose `evaluated_permission` is `"allow"`:

```typescript
const result = await callTool(event.name, event.input); // you write callTool()
await client.beta.sessions.events.send(session.id, {
  events: [{
    type: "user.custom_tool_result",
    custom_tool_use_id: event.id,
    content: [{ type: "text", text: result }],
  }],
});
```

`custom_tool_use_id` takes `event.id`, the ID of the `agent.custom_tool_use` event being answered. The server can refuse an answer with a 400 once it has archived the calling thread, so catch `Anthropic.BadRequestError` around the send, log it and continue.